A dedicated Amplitude user, meaning an account created only for Claude Tag's Amplitude connector, does two jobs on the **Sign in to Amplitude as Claude** route. It limits Claude to the Amplitude projects that the admin adds the user to, since Claude acts with the signed-in user's project access. It also keeps Claude's activity in Amplitude traceable to one account. The admin signs in as this user, not with their own account, while adding the connector.